**If we hit the spend cap on Claude Platform on AWS, does it clear after a rolling 30 days?**

The cap follows the calendar month, with no rolling window. The Start, Build, and Scale usage tiers each carry a monthly spend cap, and once your organization's usage for the month reaches it, API requests fail with HTTP 429.

Retrying doesn't get past this particular 429. Requests keep failing until 00:00 UTC on the first day of the next month, so a cap reached on the 12th blocks you for the rest of that month. Moving to a higher tier restores access sooner. To raise the cap or end the block early, request a higher tier.